**Can meetings be created or deleted through Zoom MCP?**

Creating, updating, listing and deleting meetings are four operations for which the current Zoom MCP surface offers no deterministic tool. Anyone looking for such a tool among Zoom's MCP tools will not find one, according to the meeting-lifecycle example of the `zoom-mcp` skill. This skill belongs to the Zoom plugin for Claude, which lives at `partner-built/zoom-plugin` in the GitHub repository `anthropics/knowledge-work-plugins`. The example's exact wording is that the surface "does **not** expose deterministic meeting create, update, list, or delete tools."